**Error handling that can't rely on a code during EFS activation**

A script that branches on `error.details.error_code` will find nothing to branch on in one activation failure. When you activate a customer-owned Amazon S3 bucket through the Admin API for Enterprise Frontier Safeguards (beta), Anthropic may refuse the bucket's name, region, or AWS account ID. The instructions for fixing the problem arrive in `message`, so have the script show that field. This refusal is returned as a 400 error whose `error.details.error_code` is absent.